While a customer stands at the counter of an auto-repair garage, a Claude agent checks parts suppliers and labor guides to build a quote. It is thorough and slow, and the service writer ends up apologizing for the wait.

An elapsed-time clock is the Claude Platform lever for agent runs that should finish sooner. It has two parts: tell the model that time matters, and show it how much time has elapsed. The garage's developer states in the prompt that a customer is waiting and supplies the elapsed time as the run proceeds.

In Anthropic's tests, this cut run time by 7% to 47%, at the price of a few points of score. It is a tradeoff, not a free win, and the numbers are internal and directional. The developer compares quote accuracy before and after enabling the clock.